Opus 5.6 is the Claude model to start with for most workloads on Claude Platform. It is built for long-running agentic coding and knowledge work, and the Claude API addresses it as `claude-opus-5-6`. The model came out on December 21, 2026, with the status Active (latest), making it the newest Opus release at that point. Its retirement date is given as a lower bound: not sooner than December 21, 2027, which is one year after the release.